Three decisions make up the recommended setup for prebuilt tools in Claude Managed Agents. First, enable them through `agent_toolset_20260401`. Second, disable the two web tools, `web_search` and `web_fetch`, and switch one on later only if a job needs it. Third, choose the permission policy for the toolset, where the recommended choice is `auto`. In the toolset's `default_config`, that third decision is written as:

```json
"permission_policy": { "type": "auto" }
```